**Q: So here's the situation: two of us handle onboarding, and I suspect my teammate already invited someone before I did. What does the Claude API say if there's an invite still waiting for that address?**

A: The organization Invites resource of the Claude API has an error for exactly this: `invite_already_exists`, with HTTP status 400. It means that a pending invite already exists for the email address, and the error message names that invite, so you can tell which one it is. The `details` object is `InviteAlreadyExistsErrorDetails`. If the address instead belongs to a user already in the organization, the code is `already_member`, whose message names the user.